A setup script for a library's book-recommendation agent loops over two Kubernetes namespaces and generates a fresh random string for each. A reviewer asks whether the outbound proxy's key is meant to differ between them.

It isn't. The egress gateway of self-hosted Claude Managed Agents uses one gateway key, generated once with `openssl rand -hex 32`. That same value goes into a generic secret named `cma-egress-gateway-key`, under the key `gateway-key`, in both the `cma` and `cma-server` namespaces:

```bash
GATEWAY_KEY=$(openssl rand -hex 32)
printf %s "$GATEWAY_KEY" | kubectl -n cma create secret generic cma-egress-gateway-key --from-file=gateway-key=/dev/stdin
printf %s "$GATEWAY_KEY" | kubectl -n cma-server create secret generic cma-egress-gateway-key --from-file=gateway-key=/dev/stdin
unset GATEWAY_KEY
```

The script should generate the value before the loop and reuse it. The last line clears the variable from the shell. This work belongs to the install's second step, together with the certificate authority.